**Answering calls that return tool_reference blocks when async tools are on**

*We use async tools in the Claude Messages API, so I assumed every tool could reply "running" first and finish later. Does that include our tool that hands back `tool_reference` blocks?*

No. A call that returns `tool_reference` blocks accepts only one result. Let the tool finish, then answer the call with a single final result, and put no other blocks in it: no text, images, or documents.

That habit avoids two 400 errors. Mixed content triggers `cannot be mixed with other content`. A `tool_reference` block inside a result with `status: "running"`, or inside a later result for the same call, triggers "a `tool_result` that holds a `tool_reference` block". Your other calls can stay async.